`registration_pending` is a `503` error from `POST /v1/organizations/plugins` in the Claude Enterprise Plugins API. It means the plugin was created but its registration did not complete. Do not resend the create request. Upload the same files as a version of the plugin given in `details.plugin_id`. Any other `5xx` status is less definite: the plugin might have been created, so find out whether the upload was stored.